**Q: My script exits as soon as a Managed Agents stream shows `session.error`. An error means the run is over, right?**

Not necessarily: the Claude Managed Agents session may retry. In an interactive loop built on the Anthropic CLI (`ant` 2.14.1 or later, with `jq`), print the error and keep reading. The beta stream command's transform copies `error.message` into a field named `err`:

```sh
exec {stream}< <(ant beta:sessions:events stream --session-id "$SID" \
  --transform '{type,text:content.#(type=="text").text,err:error.message}' --format jsonl)
# pause, then send the kickoff message here

while IFS= read -r -u "$stream" event; do
  case $(jq -r .type <<<"$event") in
    session.status_idle|session.status_terminated) break ;;
    session.error) printf '\n[Error: %s]\n' "$(jq -r '.err // "unknown"' <<<"$event")" ;;
  esac
done
```

The `session.error` branch has no `break`, and it falls back to `unknown` when no message is present.